**Q:** I assumed `client.Messages.Batches` handles every kind of Claude batch in Go, and that betas are just an extra option on it. True?

**A:** No. The Claude Go SDK has a separate entry point for that case. A Message Batches API batch that depends on a beta feature goes through `client.Beta.Messages.Batches`, while `client.Messages.Batches` serves batches that need no beta.

Switching the service also means switching the types. Each batch type has a twin whose name begins with `Beta`, and the beta service uses those twins. `MessageBatchNewParams` becomes `BetaMessageBatchNewParams`, which carries the `Betas` field that names the feature, and `MessageBatchGetParams` becomes `BetaMessageBatchGetParams`:

```go
batch, err := client.Beta.Messages.Batches.Get(ctx, id, anthropic.BetaMessageBatchGetParams{})
```

Plan on updating the creation, polling and result-reading code together.